File checkpointing is a Claude Agent SDK feature that tracks the file modifications an agent makes through three tools during a session: Write, Edit, and NotebookEdit. With checkpointing enabled, the SDK creates a backup of a file before one of those tools modifies it. The backups let an application rewind files to any previous state in the session by calling `rewindFiles()` in TypeScript or `rewind_files()` in Python.